**Off by default, on by name: possible with MCP tools?**

Honestly I'd rather not maintain a list of everything to disable. Using Claude's MCP connector from Go, can I flip it around so I only write down the tools I want, say `search_tickets`?

**Answer:** Yes, that's allowlist mode. In the Anthropic Go SDK, set `DefaultConfig` on `BetaMCPToolsetParam` to disabled, then enable individual tools by name in `Configs`.

```go
{OfMCPToolset: &anthropic.BetaMCPToolsetParam{
    MCPServerName: "my-server",
    DefaultConfig: anthropic.BetaMCPToolDefaultConfigParam{Enabled: anthropic.Bool(false)},
    Configs:       map[string]anthropic.BetaMCPToolConfigParam{"search_tickets": {Enabled: anthropic.Bool(true)}},
}},
```

The connector is in beta, so this entry goes in `Tools` on `client.Beta.Messages.New`, with `anthropic.AnthropicBetaMCPClient2025_11_20` in `Betas` and an `MCPServers` entry named "my-server".